**Recipe: merging evaluation logs that name Claude Haiku 4.5 in different ways (Python)**

Evaluation results gathered from several clouds look like many models when they are one, because the model ID of Claude Haiku 4.5 depends on the platform. This lookup groups the cloud rows:

```python
HAIKU_45_CLOUD_IDS = {
    "Amazon Bedrock": "anthropic.claude-haiku-4-5",
    "Amazon Bedrock (bedrock-runtime)": "global.anthropic.claude-haiku-4-5-20251001-v1:0",
    "Claude Platform on AWS": "claude-haiku-4-5",
    "Microsoft Foundry": "claude-haiku-4-5",
    "Claude Models on Google Cloud (Google managed)": "claude-haiku-4-5@20251001",
    "Claude Models on Google Cloud (Anthropic managed)": "claude-haiku-4-5-20251001",
}

def is_haiku_45(model_id: str) -> bool:
    return model_id in HAIKU_45_CLOUD_IDS.values()
```

**Keep a platform column.** Six platforms yield five distinct strings, since Microsoft Foundry and Claude Platform on AWS both use the plain, undated `claude-haiku-4-5`. The ID alone cannot tell those two apart.

**Do not require a date.** A filter on `20251001` would catch the bedrock-runtime row and both Google Cloud rows, and would miss Amazon Bedrock's `anthropic.claude-haiku-4-5` along with the two plain IDs.

**Do not normalize punctuation in configuration.** Replacing `@` with `-` turns the Google-managed ID into the Anthropic-managed one.

**Tag the questions by date.** When the merged results test factual recall, sort them against the two cutoffs of Claude Haiku 4.5. Feb 2025 is the reliable knowledge cutoff, through which the model's knowledge is most extensive and reliable. Jul 2025 is the training data cutoff. Reporting three groups (through February, March to July, and after July 2025) keeps questions beyond the reliable date from being mixed in with the rest.